**Q: After many rounds of eval-driven tuning, my Claude system prompt has grown long and mushy. Is that just the price of iterating?**

It is what happens when rounds skip a de-fluff pass, a cleanup that removes vague text from the prompt. Without one, prompts build up a sediment of vague, unfalsifiable advice: lines so general that no result could show whether they are working.

That sediment hurts in two ways. It costs tokens, and it dilutes the instructions that matter.

Make the de-fluff pass part of every hill-climbing round (each cycle of changing the app and re-running the eval) instead of a one-time cleanup. Each round, look for advice that is vague and can't be checked, and cut it before it accumulates.